**Keeping the prompt cache when branching a Claude Code conversation**

Delivering a worktree briefing as a message, and leaving the system prompt unchanged, allowed a new background session to retain the prompt cache of the conversation it came from. Claude Code adopted this approach in version 2.1.257, released on September 1, 2026, replacing the earlier system-prompt change. The command that benefited was `/fork`.